When several MCP servers share one Claude Enterprise MCP tunnel, each has its own custom connector, and you need to pick out the log entry for the one under test. Match on the hostname from the connector's URL. The tunnel's proxy, `mcp-proxy`, puts that hostname in its `request completed` lines under the field `request_host`. Once you have the right line, the answer that the MCP server gave is the value of the field `status`.